A junior estimator at a welding shop notices that a new request leaves the material blank. If it turned out to be an alloy the shop cannot weld, the job would be impossible, so he asks whether intake should halt right there.

The `customer-inquiry-intake` skill in the Claude for Manufacturing plugin checks manufacturability first, and a hard disqualifier, a constraint that rules the job out, stops the sequence before the customer is asked anything. A blank does not qualify. The skill holds that a hard disqualifier that is only arguable from a missing field is not a disqualifier. It is a scoring input, and Claude is told never to stop the sequence on a blank.

For the welding job, the unstated material goes on the missing register, intake continues, and the provisional bid/no-bid recommendation names which unanswered questions would change it.